**Q: A command in Anthropic's Small Business plugin runs several skills in sequence, and each skill has its own connector needs. How is it decided whether the command can run?**

Commands inherit the connector requirements of the skills they chain together. The deciding one is the lead skill: its requirement determines whether the command can start. The optional legs, the further steps in the chain, degrade per skill, so a missing optional connector weakens its own step instead of blocking the start.

`/call-list` shows the pattern. HubSpot is what it needs to start, while Mail (Gmail or Microsoft 365) adds email context and Google Calendar adds the calendar blocks.